A founder selling bookkeeping software has settled on three price levels and needs a page showing them, then wants the site live. He has installed and signed in to his website tool but isn't sure how to phrase the request or whether a special command is required.

The Flint plugin, listed in the Claude plugin marketplace for Flint's AI website builder, offers two routes once a user has authenticated. One is to make requests conversationally. The other is to call the plugin's skill directly with `/flint:edit-site`, followed by the request. The listing's examples include one that matches his need:

```
/flint:edit-site Add a pricing page with three tiers to my site
```

When he wants the site published, another of the listing's example requests applies, written as a plain sentence:

```
Publish my site
```